For Claude to give an accurate answer about the weather right now, it needs real-time conditions to combine with what the user asked. Those conditions come from the developer's server, which calls a weather API and returns the result. The server does so after Claude asks for weather data for the location in question, and Claude can ask because the prompt explained how weather data is retrieved. The whole exchange is an example of tool use.